**How do I know which keys are legal inside `hookSpecificOutput`? Every example I find seems to use different ones.**

They differ because the valid keys depend on the event. In the Python Agent SDK, the value under a hook's `hookSpecificOutput` key has the type `HookSpecificOutput`, a discriminated union of event-specific `TypedDict` types. The discriminator is `hookEventName`: its value determines which other fields are valid.

With `"hookEventName": "PreToolUse"`, for example, fields such as `permissionDecision` and `updatedInput` are available. With `"hookEventName": "Notification"`, the only other field is `additionalContext`. Set `hookEventName` first, then use the fields of that event's type:

```python
{
    "hookSpecificOutput": {
        "hookEventName": "PreToolUse",
        "permissionDecision": "deny",
        "permissionDecisionReason": "Dangerous command blocked",
    }
}
```